An operations manager wants to plug another supplier into an existing integration, and he expects a quick yes. He argues that it's just an internal tool and that the team already does something similar.

All three points appear as traps in the `is-this-a-problem` skill, part of the product-legal plugin in Anthropic's GitHub repository anthropics/claude-for-legal. A trap is a question that seems fine but may have a twist.

- Adding a vendor: it may touch a new data category, potentially implicating privacy and vendor-risk regimes. Ask, "What data flows to them?"
- "It's just an internal tool": internal tools still process personal data. Ask, "Whose data does it touch? Employees, customers, third parties?"
- "We already do something similar": the difference is usually where the issue lies. Ask, "Similar how? What's actually different?"

When an answer suggests a real issue, Claude flags it for research and routes it.